`/v1/messages` is the Messages API endpoint, and the data handling terms of strict tool use (`strict: true` on a Claude API tool, enforcing JSON Schema on its inputs) apply to it. Those terms have two parts. Zero data retention eligibility is qualified, with restrictions for Covered Models. HIPAA eligibility holds on the condition that JSON schema definitions contain no protected health information (PHI).